`DISABLE_TELEMETRY` is an environment variable that turns off Claude Code's operational telemetry when set to `1`:

```
DISABLE_TELEMETRY=1
```

It matters to organizations using customer-managed encryption keys (CMEK) on Claude Platform. When Claude Code connects through an LLM gateway or proxy, meaning a custom `ANTHROPIC_BASE_URL`, CMEK does not apply to that telemetry.